**Volumes of the `mcp-proxy` service**

`mcp-proxy`, the proxy service in the programmatic-access compose file for MCP tunnels on Claude Platform (research preview), has two mounts, and both are read-only. Its configuration file `./config/mcp-proxy.yaml` appears in the container at `/etc/mcp-gateway/config.yaml`, and `./data` appears at `/data`.

```yaml
    volumes:
      - ./config/mcp-proxy.yaml:/etc/mcp-gateway/config.yaml:ro
      - ./data:/data:ro
```

The `setup` service, which provisions the tunnel, mounts the same folder as `./data:/data` with write access.